**Clicking through the Entra wizard without changing anything**

Accepting every default in the Claude Console's **Connect workload** wizard leaves the Microsoft Entra setup on v1, which serves tenants whose existing registrations emit v1.0 tokens. An Azure Kubernetes Service (AKS) pod whose decoded token shows `"ver": "2.0"` carries the issuer `https://login.microsoftonline.com/<TENANT_ID>/v2.0`, and the federation issuer needs that string as its `issuer_url`. The control that decides this is the **Token issuer** selector, and the option for such pods is **v2.0 (login.microsoftonline.com)**.